**Anatomy of the ScreenShareManager class**

The partner-built Zoom plugin in Anthropic's knowledge-work-plugins repository contains a screen share subscription guide for the Zoom Video SDK on Windows. Its complete C++ example is a class named `ScreenShareManager`, which manages Canvas API screen share subscriptions through their whole lifecycle. The Canvas API is the approach in which the SDK renders a shared screen directly to a window handle that the app supplies.

The file opens with its headers and the SDK's namespace macro:

```cpp
#include <windows.h>
#include <map>
#include "zoom_video_sdk_api.h"
#include "zoom_video_sdk_interface.h"
#include "zoom_video_sdk_delegate_interface.h"

USING_ZOOM_VIDEO_SDK_NAMESPACE
```

`ScreenShareManager` derives from `IZoomVideoSDKDelegate`, the interface whose callbacks report session, user and share events. Its constructor receives two things, an `IZoomVideoSDK*` and the `HWND` of the window where shares appear, and stores them as `sdk_` and `mainShareWindow_`.

The remaining state is a list of active shares. A share action, `IZoomVideoSDKShareAction`, represents one specific share stream, and each tracked share is described by a small struct:

```cpp
struct ShareSubscription {
    IZoomVideoSDKShareAction* action;
    IZoomVideoSDKUser* user;
    ZoomVideoSDKShareType type;
    bool isSubscribed;
};
std::vector<ShareSubscription> activeSubscriptions_;
```

The share action pointer is the key for this vector. `FindSubscription` loops over the entries until one has a matching `action`, and `RemoveSubscription` deletes matching entries with `std::remove_if` followed by `erase`.

Deriving from `IZoomVideoSDKDelegate` obliges the class to implement every required callback, including those unrelated to screen sharing. The example satisfies this with empty overrides for `onSessionJoin`, `onError`, `onUserJoin`, `onUserLeave`, `onUserVideoStatusChanged` and `onUserAudioStatusChanged`. A closing comment says that all other required callbacks are to be implemented as empty too.